`BetaWorkspaceMember` is the object type that the Claude API returns from Get Workspace Member, one of its beta organization endpoints. A request to `GET /v1/organizations/workspaces/{workspace_id}/members/{user_id}` names one Workspace and one User by their IDs, and the reply is a `BetaWorkspaceMember` object for that member of the Workspace.